An application that launches Claude Code can pass in parent settings, and an invalid hook entry among them should be reported to that application's developer. Such entries are labeled `parent managed settings`. Invalid entries from other managed sources are for their administrator to fix or remove, and users without that role forward the output to their administrator. All of these lines appear on stderr in a `-p` run under the header starting `Managed settings contain invalid entries, including PreToolUse/PermissionRequest hooks that are NOT loaded`.